**Retiring a non-human identity in the Claude API**

An organization that no longer needs one of its named non-human identities, which the Claude API calls service accounts, can archive it. The request is a POST that carries the account's ID as a string in the URL path, in the position of `service_account_id`: `/v1/organizations/service_accounts/{service_account_id}/archive`. Live federation rules must stop targeting the account first, and authentication takes an `org:admin`-scoped OAuth access token instead of an Admin API key. The name of this endpoint is Archive Service Account.